**Refactoring log: growing a one-shot Rust prompt into a short dialogue**

This log follows a command-line chess tutor built on the Anthropic Rust SDK, the beta async library for the Claude API.

*Commit 1.* The request set only a model, a token limit and a message. `MessageCreateParams::builder()` exposes a method for every parameter, and the code will not compile while a required one is missing.

*Commit 2.* Three lines went in ahead of `.build()`: a system prompt, adaptive thinking and an effort level of high.

```rust
let params = MessageCreateParams::builder()
    .model(Model::ClaudeOpus5_6)
    .max_tokens(1024)
    .messages([MessageParam::user("Why develop knights before bishops?")])
    .system("Be brief.")
    .thinking(ThinkingConfigAdaptive::new())
    .output_config(OutputConfig::new().effort(EffortLevel::High))
    .build();
```

*Commit 3.* The tutor had been printing `text()`, which returns the text of a reply. Showing anything else means iterating over the content blocks, the typed pieces stored in the reply's `content` field. Thinking blocks keep their content in `thinking`, text blocks keep theirs in `text`, and a wildcard arm skips the rest.

```rust
let reply = client.messages().create(&params).await?;
for block in &reply.content {
    match block {
        ContentBlock::Thinking(block) => println!("Thinking: {}", block.thinking),
        ContentBlock::Text(block) => println!("{}", block.text),
        _ => {}
    }
}
```

*Commit 4.* A follow-up turn was added. The call above passes `&params`, so the parameters remain available afterward. Claude's reply is appended first, the player's next question second, and the extended parameters are sent again.

```rust
let params = params
    .add_message(reply)
    .add_message(MessageParam::user("Tell me more."));
let reply = client.messages().create(&params).await?;
```

The second `reply` can go through the same block loop as the first.